Consider a Claude Sonnet 5.5 task expected to produce 250K tokens of output. That exceeds the 128K limit of the synchronous Messages API, yet it fits within the 300K ceiling available in beta for batch processing. Two things are needed to reach the larger limit: submitting the work through the Message Batches API, and sending the beta header named `output-300k-2026-03-24`.